How does a GitHub Actions run become a service account on the Claude API? It exchanges its OIDC token for a short-lived access token acting as that account in a workspace. The exchange is governed by a rule that has an `issuer_id`, an `oauth_scope`, a `workspace_id`, and a target such as `target = { service_account = { service_account_id = anthropic_service_account.ci.id } }`. The Anthropic Terraform provider calls it `anthropic_federation_rule`. Since the workflow authenticates with this rule, a Terraform output can expose the rule's `id`.